**When a telemetry destination stops receiving data after failures**

Failed deliveries can cause a Claude organization's telemetry destination to be switched off automatically, and it then receives nothing until an administrator re-enables it. An operator can confirm that this happened by checking the compliance activity feed, `GET /v1/compliance/activities`, for the type `platform_telemetry_destination_auto_disabled`. If the destination was deleted instead, the feed shows `platform_telemetry_destination_deleted`; its original registration appears as `platform_telemetry_destination_created`.

```
GET /v1/compliance/activities?activity_types[]=platform_telemetry_destination_auto_disabled
```